A release manager suspects that one stage of shipping eats most of the schedule. He would like to see it laid out visually, but he hesitates to create yet another chart someone must maintain.

A Claude Code team engineer had a similar question, as Kevin Martin recounts in his December 16, 2026 claude.com article. The engineer wanted to see where time goes when products are rolling out, and Claude built a timeline artifact (an artifact is anything Claude makes for you) to visualize it. Some bars ran much longer than others, which led the engineer to a hypothesis. When they asked Claude to check it, the hypothesis turned out to be false.

The timeline got one refresh, when Claude ran that check, and no more. The team lists it as an ephemeral artifact, one made for a single short-lived purpose and not maintained afterward.